**Q: Once the `build-mcp-server` skill finishes asking questions, what does Claude actually do next?**

Phase 5 of that skill, which belongs to the mcp-server-dev plugin, begins once four decisions are settled: deployment model, tool pattern, framework and auth. Claude is then told to do one of four things:

- **Remote HTTP server, no UI:** scaffold inline with `references/remote-http-scaffold.md` (portable) or `references/deploy-cloudflare-workers.md` (fastest deploy).
- **MCP app with UI widgets:** summarize the decisions and load `build-mcp-app`.
- **MCPB, a local server bundled with its runtime:** summarize the decisions and load `build-mcpb`.
- **Local stdio prototype:** scaffold inline and flag the MCPB upgrade path.

On a handoff, the skill has Claude restate the design brief in one paragraph so the next skill doesn't ask the same questions again.